**First time wiring Claude Platform on AWS into Go. What's the minimum I need to know: import, constructor, workspace?**

Start with the aliased import from the Anthropic Go SDK:

```go
import anthropicaws "github.com/anthropics/anthropic-sdk-go/v2/aws"
```

The `anthropicaws` alias keeps the name from colliding with `github.com/aws/aws-sdk-go-v2/aws` when a file imports both packages. The constructor is `anthropicaws.NewClient(ctx, cfg)`, where `cfg` is an `anthropicaws.ClientConfig` value. To choose the workspace, set `WorkspaceID` on that config, or provide the `ANTHROPIC_AWS_WORKSPACE_ID` environment variable. This support for Claude Platform on AWS is available in beta.